**Two rejected console addresses in self-hosted Managed Agents, corrected**

Consider `http://agents.example.com:8443` and `https://agents.example.com:8443/home` as console addresses for a self-hosted Claude Managed Agents server. The first has the wrong scheme, which matches the log text `console.url is not an https URL`; switching to `https` fixes it. The second has `/home` after the port, which matches `console.url carries a path`; deleting that part fixes it. Both end up as `https://agents.example.com:8443`, a value with scheme, host, and port and nothing more. The setting that takes this value is `console.url`, and a restart follows the correction.